**`max_retries=10` in the reference async tool loop**

The reference Python loop for async tools on the Claude Messages API creates its client with 10 retries, where the SDK's default is 2:

```python
import anthropic

client = anthropic.Anthropic(max_retries=10)
```

Those retries usually take under a minute, or longer if the API says how long to wait. If the last one fails too, or the error is one that the SDK doesn't retry, the loop ends. Its `finally` block then stops the work of the slow tool calls that are still running.